When the Claude Code analytics dashboard on a Claude Team or Enterprise plan shows usage metrics but nothing about shipped PRs or lines of code, three conditions can explain it. The repositories may live on GitHub Enterprise Server instead of github.com, the organization may have Zero Data Retention enabled, or it may use customer-managed encryption keys. In each case the dashboard omits contribution metrics, the public beta feature that depends on GitHub integration.